Claude Desktop on 3P versions before 19.56994.0 handle files exchanged with managed MCP servers under older rules. Claude asks no separate question about the files, and the size limits count all the files of one call together: up to 100 MB to send and 25 MB to save. From 19.56994.0, Claude asks once before the first file sent to a server and once before the first file saved from it.